**Q: I just heard that Claude added link sharing for project threads. Does that mean the threads in my personal projects are now visible to other people by default? That would be a nasty surprise.**

No. According to the Claude changelog entry of November 13, 2026, a thread in a personal project stays private until you share it. The arrival of link sharing, which was announced in beta for Pro and Max plans, does not open up your threads by itself. Sharing a thread by link is a step that you take as its owner. Once you have shared one, anyone who opens the link must be signed in, and they can only read it.